A professional bug hunter is comparing programs and wants to know what a successful attack on Anthropic's biological safeguards could earn him. Anthropic's Model Safety Bug Bounty Program pays up to $35,000 for each novel, universal jailbreak identified, where universal means that the technique works across a wide range of prompts. That figure is a ceiling and not a flat fee. Bounties are awarded on a sliding scale, based on an internal grading rubric that determines how detailed and accurate the extracted responses are. Anthropic is interested only in jailbreaks that reveal substantial amounts of harmful information, judged by its sole criteria and discretion. The Program runs through HackerOne, requires acceptance by application, and covers only biological jailbreaks of Anthropic's Constitutional Classifiers.